UpdateSession (`POST /v1/sessions/{session_id}`) modifies an existing session in Claude Managed Agents (beta). It can change the session's `metadata` and `title`, its `agent.tools` and `agent.mcp_servers`, or its `budget`, the session's cost cap. Conditions apply to some of these: the two `agent` fields need an `idle` session, and a budget cannot be added after creation. The method is `client.beta.sessions.update` in the Python and TypeScript SDKs and `client.Beta.Sessions.Update` in Go.